The team behind a trip-planning assistant wants a short caption on screen, telling the traveler what Claude is working on. They set `display` to `"titles"` in the `thinking` parameter of their Claude API request. Their test script sends an ordinary request that waits for the whole response, and no caption ever arrives.

```json
"display": "titles"
```

Thinking titles, a beta feature that shows what Claude is working on, have two limits. Only streaming requests get them, so the team's non-streaming test cannot produce any. The request has to be streamed for titles to appear.

The second limit remains after switching to streaming: not every thinking block gets a title. The trip planner's interface should therefore treat a title as optional, for example by leaving a generic "Planning your route" label in place when a block has none.